**Can the legacy Usage and Cost API give me cost data on the Anthropic managed Google Cloud offering?**

*Our finance dashboard has used both halves of the Usage and Cost API for a long time. I assumed I could point it unchanged at Claude Models on Google Cloud (Anthropic managed).*

Only part of that dashboard's calls will carry over. The Usage and Cost API is the legacy reporting interface, and Claude Models on Google Cloud (Anthropic managed) supports its usage endpoint only. The cost side of that legacy API isn't part of the supported set.

The other reporting option on this offering is the Usage and Cost Analytics API, which is available and is in beta. The two names are close, so check which one your dashboard calls: the Analytics API (beta) is supported, while the legacy API is limited to usage.